**Outdated style rules in Claude Opus 5.6 system prompts**

Outdated style rules are system prompt instructions about writing that no longer help, such as a rule telling the model to drop grammar for the sake of brevity. When Claude Opus 5.6's writing is hard to follow in an application that calls the Claude API, remove rules of this kind. Anthropic tested the model without them and found that it wrote more naturally, and the more natural prose was easier to read.